**A support conversation about a customer-held EFS bucket**

A company resells Claude to its own customers. One customer is creating an Amazon S3 bucket for Enterprise Frontier Safeguards (EFS) with the Terraform setup and messages the company's engineer.

**Customer:** What do you need before I run it?

**Engineer:** Your AWS account ID, the bucket name and the AWS region. We register the bucket. Wherever the setup points you to the Claude Console or Anthropic, come to us instead.

**Customer:** Is this the right command for bash, after `terraform init`?

```bash
AWS_REGION=us-east-1 terraform apply -var "bucket_name=<bucket name>" \
  -var "organization_id=<organization id>" -var "region=us-east-1"
```

**Engineer:** Add `-var "user_profile_id=<your uprof_ ID>"` on every apply, unless your copy has it written in. We would pass it too if we applied for you. With it, the roles accept only Anthropic's calls for you. Empty, they accept calls for our whole organization, which can include our other customers.

**Customer:** And if I forget it next time?

**Engineer:** The apply stops before changing anything. The roles' external ID is `anthropic-efs:<organization_id>:<user_profile_id>`, or `anthropic-efs:<organization_id>` without a profile, and the role names hold 20 characters of a SHA-256 digest of that ID and the bucket name. Changing either ID halts the apply. Forcing it replaces the roles, and after "Test setup" has passed, that locks Anthropic out of your bucket.

**Customer:** Who runs that test?

**Engineer:** We do, once you tell us the apply is done. It and later checks read the bucket configuration, try the roles (some refusals are intended), and write, read and delete a small object under `verify/` or `safeguards-data/verify/`. A transcripts check writes and deletes one under `transcripts/test-setup/`.